**Pairing session: the last five minutes of linking a Google Cloud project**

Priya and Wen are linking their company's Google Cloud project to its Anthropic organization in the Verification Portal. The result is called a linked cloud account. A project owner has run the setup that gives Anthropic verification access, and Wen has answered the question about what the project is used for.

**Wen:** Access is granted. Are we finished?

**Priya:** Not yet. Click **Verify** and wait until the portal says that the account is linked. If it shows more prompts after that, work through them. **Done** is the last click.

**Wen:** I clicked **Done**, and it opened a page for the account. What am I checking?

**Priya:** The status. You want to see **Linked**. If you see a different status or an error, the Linked cloud accounts troubleshooting guide has the fix.

**Wen:** It says **Linked**, but I don't see the project ID that I typed. There's a number here.

**Priya:** That's normal for Google Cloud. The portal takes the project ID when you enter the account, and then lists the project by its project number. Compare what you see with our project number.

**Wen:** They match. Is anything left?

**Priya:** There can be one more task, and it depends on why you linked. We linked for the Cyber Verification Program, so we have to turn on program access for the linked account. That applies to Google Cloud projects and AWS accounts. A team that links in order to send user profile IDs has a different task: it tells its Anthropic account team which accounts or projects it linked.